**I noticed that validate-plugins releases get version tags, yet I was told to put a commit hash in my workflow. My guess is that the tags are only there for people to read. Have I got that right?**

Yes. The RELEASING.md file for the validate-plugins GitHub Action in anthropics/claude-plugins-community puts it this way: "The tag exists for human reference only. The `uses:` line takes the SHA."

Each release is tagged as `validate-plugins/vX.Y.Z`, which gives a person a readable version name for a commit. Your workflow should not reference that tag. A tag is a mutable ref, one that can be moved to other code, and the same file warns that a mutable ref lets anyone who can push to the repository run arbitrary code in every consumer's CI. Put the full commit SHA after the `@` in your `uses:` line.